A team building a recipe-archive service wants Claude to read scanned cookbooks saved as PDF files. Before committing, the lead developer asks three things: whether the capability is still experimental, whether it forces the choice of one particular model, and what its data retention status is.

PDF support on Claude Platform has stable status. All active Claude models can process PDFs, and the supported list includes `claude-opus-5-6`, `claude-sonnet-5-6` and `claude-haiku-5-5`, so the team does not have to pick an active model on the basis of whether it reads PDFs. The feature is also eligible for zero data retention (ZDR), although restrictions apply to Covered Models.

To use it, the team sends each cookbook through the Messages API inside a `document` content block, keeping within the limits on request size and page count.